A major version upgrade of the Anthropic Go SDK is the way to move to a new Claude API version. Each major version uses the API version that was current at its release, so installing a new major version changes what your requests use. API version `2026-10-21` was first used by SDK version 2.0.0, which installs with this command:

```bash
go get github.com/anthropics/anthropic-sdk-go/v2
```